**The Developer role in the Claude Console**

Developer is a Claude Console role with the following permissions:

- Use the playground and Claude Code
- Manage API keys and webhook endpoints
- View usage and cost data
- Manage vaults and credentials
- View session traces
- Download files
- View MCP tunnels

It is one of six roles, alongside User, Claude Code User, Limited Developer, Billing, and Admin.